**Code review question: my reconnect helper for Claude Managed Agents (Go SDK) checks `stream.Err()` at the bottom. One check is enough, right?**

You need two, because reconnecting uses two iterators and each reports its own error. The history iterator over past events is checked with `history.Err()` after its loop, and the live stream with `stream.Err()` after its loop. The stream is also released with `defer stream.Close()`.

```go
stream := client.Beta.Sessions.Events.StreamEvents(ctx, session.ID, anthropic.BetaSessionEventStreamParams{})
defer stream.Close()

history := client.Beta.Sessions.Events.ListAutoPaging(ctx, session.ID, anthropic.BetaSessionEventListParams{})
for history.Next() {
    // record history.Current().ID
}
if err := history.Err(); err != nil {
    panic(err)
}

for stream.Next() {
    // handle stream.Current(), skipping recorded IDs
}
if err := stream.Err(); err != nil {
    panic(err)
}
```

The history check sits before the live loop, so a failed listing is caught before tailing begins.